**Code review: tool dispatch for a Claude Sonnet 5.5 assistant (Anthropic Python SDK)**

The change under review handles `tool_use` blocks, the parts of a Claude API response in which Claude asks the application to run a tool. The assistant offers two tools, `weather` and `news`, implemented as Python functions of the same names. The submitted version has problems:

```python
# Submitted (needs changes)
block = next(b for b in response.content if b.type == "tool_use")
result = weather(block.input["location"])
```

**Only one call gets handled.** Claude Sonnet 5.5 may request several tools in parallel within a single assistant turn. Gather all of the `tool_use` blocks and run each one.

**The tool name is ignored.** With more than one tool on offer, the code has to branch on `tool_use_block.name` and take that tool's arguments from `tool_use_block.input`: `location` for `weather`, `topic` for `news`. An unrecognized name should produce `{"error": "Unknown tool"}` as its result.

**Nothing ties the result to its call.** Each call needs its own `tool_result` block, and `tool_use_id` carries the `id` of the `tool_use` block being answered. Serialize the content with `json.dumps`.

```python
# Revised
tool_use_blocks = [block for block in response.content if block.type == "tool_use"]
tool_results = []
for tool_use_block in tool_use_blocks:
    if tool_use_block.name == "weather":
        tool_result = weather(tool_use_block.input["location"])
    elif tool_use_block.name == "news":
        tool_result = news(tool_use_block.input["topic"])
    else:
        tool_result = {"error": "Unknown tool"}
    tool_results.append(
        {
            "type": "tool_result",
            "tool_use_id": tool_use_block.id,
            "content": json.dumps(tool_result),
        }
    )
```

**Check the empty cases in the functions too.** The mock tools in the Claude Cookbook's extended thinking example always return something, so Claude receives a tool result even when a lookup finds nothing. Its `weather` falls back to `{"error": f"No weather data available for {location}"}`, and its `news` falls back to `{"headlines": ["No news available for this topic"]}`. Our implementations should do likewise.